**Q: Cowork in Claude Desktop is covered by CMEK on Claude Enterprise, so the Global instructions I wrote for Cowork must be too, right?**

They aren't. Cowork **Global instructions** stay under Anthropic's key, even in a Claude Enterprise organization with customer-managed encryption keys (CMEK). The same goes for the **Instructions for Claude** section of Personal preferences. Both are set at the account level and shared across all of a user's organizations.

Account data for the users in your organization is also encrypted with Anthropic's key instead of yours. It includes names, email addresses, profile pictures, and device names.